**Sequence of delivery: how the estate-and-tax-brief skill hands over its brief**

The estate-and-tax-brief skill in Anthropic's Claude for Financial Advisors plugin sets an order for Claude's output once household data is being gathered.

1. **As soon as they arise: blocking questions.** Three things hold the file and are raised with the advisor immediately, never afterward: an unconfirmed household identity, a book-of-record question (which system the advisor treats as authoritative) that an overlapping data read is waiting on, and two systems contradicting each other about an account's present-day titling or beneficiary.

2. **Next: the markdown file.** Claude writes the brief whether or not every source was reachable. A section whose source was missing holds a placeholder sentence and a pending marker. The six sections run in this order: Executive Summary, Since We Last Met, Document status, Prior-year tax look-back, Comparison table, and Flags sorted by priority.

3. **After the file exists: the chat reply.** Under the skill's Summary-First Convention, the reply begins with the very sentences of the brief's Executive Summary, not a fresh summary. The comparison table and flags are left in the file. Questions about missing data, such as a manual summary of the last meeting or a document to upload, are asked here rather than in place of the file.

4. **Later, on request: showing a cited source.** If the advisor asks to see what lies behind a citation, Claude lists `${CLAUDE_PLUGIN_ROOT}/providers/`. Where a folder is named for that system, Claude reads every file in it and follows its guidance on showing a cited source. Without such a folder or such guidance, Claude says it can't open the source from there and supplies the citation and link as the brief carries them. This step adds nothing to the brief.